**Can my MCP server just trust the user ID the client sends it?**

*My server uses elicitation to ask for extra input mid-request. The client already tells me who the user is, so can I take that at face value?*

No. Under the Model Context Protocol (MCP) specification, version 2026-07-28, servers **MUST NOT** rely on user identification provided by the client unless the server has verified it. Anything the client asserts about identity can be forged, so an unverified claim tells you nothing dependable about who is on the other end.

This applies to elicitation, the MCP feature that lets a server request additional information from a user through the client. In place of trusting client claims, servers **SHOULD** follow MCP's security best practices.